**Subclassing `BetaAbstractComputerToolset20260801` to build a driver**

`BetaAbstractComputerToolset20260801` represents the computer use tool in the Claude Python and TypeScript SDKs, and it is in beta. A driver, the code that operates the desktop, subclasses it and defines one method per tool, for example `screenshot` or `left_click`, from a set of 17 tools. The suggested starting point is a partner's driver. For writing your own, the claude-quickstarts repository offers a minimal example in both languages that controls a desktop over VNC; it is not production code.